Legal staff who want to search earlier matters and agreements, see the history behind a request, or create and update work while staying inside a Claude conversation can do so with the Sandstone connector. Sandstone, whose system holds a legal department's requests and documents, says that past work then serves as precedent instead of sitting as an archive. On the Claude marketplace the connector's tagline reads "Find and manage legal requests."